**`claude-fable-5-2` and conversations begun on other models**

`claude-fable-5-2` can pick up a Messages API conversation that started on Claude Fable 5.1 or Claude Opus 5.5. The conversation's history matters, because every Claude Fable 5.2 request gets a prefix check, which catches edits to earlier turns. If `system`, `tools` or earlier messages were changed at some point in that conversation, the continued request can receive a 400 error stating that a thinking block "is bound to a different conversation."